**I assumed any unknown key in plugin.json would break my Claude Code plugin, but I left a stray one at the top level and it still works. Why?**

Top-level keys are handled leniently. When Claude Code meets a top-level field in the manifest that it doesn't recognize, it strips the field and loads the plugin anyway. You'll see it if you run `claude plugin validate`, which lists each unrecognized top-level field as a warning.

Your assumption does hold deeper in the file. An unknown key inside a `userConfig` option, `channels` entry, `lspServers` config or `monitors` entry is an error that stops the plugin from loading.